# Comparing the four flags of `/law-student:study-plan`

The `study-plan` skill, part of the Law Student plugin in Anthropic's anthropics/claude-for-legal repository, routes its work by flag. Its argument hint lists the options:

```
argument-hint: "[--build | --update | --status | --cram]"
```

| Flag | Default when | What the skill does |
|---|---|---|
| `--build` | No plan exists | Gathers the inputs, builds the phase structure and a daily schedule for the first two weeks, and writes `study-plan.yaml` |
| `--update` | A plan exists | Re-reads `session_history`, adjusts subject priorities and `weekly_hours`, and fills in the next stretch of daily schedule |
| `--status` | Not a default | Reports what is scheduled today and this week, the score trend, slipping subjects and the next scheduled session per subject |
| `--cram` | Not a default | Forces cram mode, with 80/20 high-yield prioritization, daily MBE volume and a taper in the last 2-3 days |

Before routing by flag, the skill loads the student's profile from `~/.claude/plugins/config/claude-for-legal/law-student/CLAUDE.md`. That file holds the prep course, target study hours per day, weak subjects (MBE and essay), bar jurisdiction, exam format, bar date and, for non-bar planning, current classes. If `study-plan.yaml` is present in the same folder, the skill loads that too, and an existing file is to be extended and never overwritten.

Cram mode carries a warning of its own. Its choice of high-yield topics rests on multi-year bar exam release patterns, meaning how often subjects have appeared on the MBE and MEE. For that reason the skill tells Claude to mark any "this is definitely on the exam" claim with this tag:

```
[UNCERTAIN — past frequency is not a prediction]
```